**Q: We already use server-managed settings for Claude Code. My guess is that we still need the HIPAA example file on every machine. Right?**

Yes. The HIPAA settings example README in the anthropics/claude-code repository says that an organization deploying its files and also using server-managed settings should do both things. Have an Owner add the same keys to the server-managed settings, since the example files don't cover those. Also keep the file, deployed as `managed-settings.json`, on each computer, because Cowork (local mode) reads only the managed settings on the computer. The README points to the documentation page "How Claude Code combines managed sources" for which set of settings applies when both exist.